A gym's front-desk supervisor keeps finding members entered twice in GoHighLevel, once from a web form and once from a walk-in visit. She wants the doubles identified, though she is wary of any tool that decides on its own that two records are one person.

The `find-duplicates` skill in MakeBox AI's Contact Manager for GoHighLevel plugin for Claude works in four steps. It finds duplicate contacts, explains why they look like the same person, suggests which record to keep, and tags the others after approval. The explanation gives her something to check against what she knows of the members. The action taken on the extra records is tagging, and it waits for her approval. Asking in the chat about duplicates or doubles is the kind of request the skill is meant for.